Three pods are still listed after a shutdown that a music-licensing company's engineer expected to leave the namespace empty. He had run the Helm stop commands for a compromised, archived MCP tunnel in Claude Enterprise, on an Argo CD install, and finished with:

```bash
kubectl -n mcp-tunnel get pods
```

The rule is to run the stop commands again whenever this lists a tunnel pod. Only two kinds of pod can stay:

- The `mcp-tunnel-setup` pods of a failed setup Job, and only until the stored credentials are deleted
- With Argo CD, finished pods of the `mcp-tunnel-cert-renew` CronJob

Two of his three are finished `mcp-tunnel-cert-renew` pods, which are allowed because the install uses Argo CD. The third belongs to neither group, so he repeats the stop commands and lists the pods again.